**I copied "adding {repositories, Plugins, credentials, or domains} through the Claude Tag API is not enabled for this organization" into a string match and it never fires. Help?**

Braces in a listed Claude Tag API message mark a part that varies, so they aren't literal text to match. Similarly, "place" in a message means a channel or workspace. Branch on `error.details.error_code` instead; for this message it's `remote_sessions_not_enabled`.

In this beta API for Claude Enterprise organizations, statuses follow the code's group. Access errors, including this one, are `403`. Settings and channel errors are `400`, except `environment_not_found`, which is `404`. Add a default branch as well: handle a code that isn't listed, or a response with no code, by its HTTP status.